The `/plan` command in Claude Code enters plan mode, one of the permission modes. In screen reader mode, the opt-in plain-text interface for tools such as VoiceOver and NVDA, Claude Code does not announce that switch. The same limitation covers any permission mode change made with a command. Cycling with `Shift+Tab` behaves differently: Claude Code prints the mode you land on, such as `[plan mode on]` or `[accept edits on]`, once, and does not repeat it on later redraws.